`anthropic_beta_claude_tag_slack_channels` is a data source in the Anthropic Terraform provider, whose only official source address is `anthropics/anthropic` and which is in public beta. It lists the Claude Tag channels of a single Slack workspace. Results arrive in a read-only list called `items`. Each entry has six attributes: `id`, `created_at`, `updated_at`, `settings`, `slack` (Slack's own identifiers for the channel) and `sources` (the settings level each value in `settings` comes from).

```hcl
data "anthropic_beta_claude_tag_slack_channels" "example" {
  slack_workspace_id = "T0123ABCD"
}
```